**Q: Isn't running an MCP server for web access redundant, now that self-hosted Claude Managed Agents ships with search and fetch tools?**

Not always, because the two options differ in who controls the traffic. The built-in `web_search` and `web_fetch` tools go through your inference provider, and they are a good fit when agents need to research a topic or read up-to-date documentation. Their queries and URLs can carry session text to the provider's search service and to the sites being read.

Your own MCP server is the route to take if search queries and URLs have to remain under your control. Without that requirement, turning on the built-in tools, which are off by default, covers research and documentation lookups.